`mcp-tunnel/`, copied to a further VM, becomes a replica of a Docker Compose deployment of Claude Platform MCP tunnels (research preview) after two more steps: set `TUNNEL_TOKEN` on that host, then run `docker compose up -d`. The tunnel token and the certificates are the same across all replicas. In the programmatic flow the two steps look like this:

```bash
export TUNNEL_TOKEN=$(sudo cat data/tunnel-token)
docker compose up -d
```